**Finding the Bundle repository fields in C#, Go, Java and PHP**

Developers who set a Bundle's repository access from an SDK need the field name for their language. With the beta Claude Tag API (Claude Enterprise organizations only), read-only access goes in `readOnlyRepositories` from Java or PHP, and in `ReadOnlyRepositories` from C# or Go; both correspond to the API's `read_only_repositories`. Write access from C# or Go goes in `Repositories`, which corresponds to the API field `repositories`.